**Four wrong assumptions about self-hosted sandboxes**

Each belief below concerns Claude Managed Agents environments of type `self_hosted`, in which a worker on your infrastructure executes tools. The worker is either the SDK's `EnvironmentWorker` or the one in the `ant` CLI.

**"Any bash on `PATH` will do."** The SDK helpers look for `/bin/bash` at that literal location and skip `PATH`. TypeScript adds three requirements: Node.js 22+, and `unzip` and `tar` on `PATH`. Python and Go handle archive extraction through their standard libraries.

**"I can switch off path checks with `unrestricted_paths`."** `AgentToolContext`, the SDK object that confines the file tools (`read`, `write`, `edit`, `glob`, `grep`), has dropped that option and raises if it receives it. Widen access by adding directories to `allowed_roots`.

**"Memory store directories must be added to those lists by hand."** `EnvironmentWorker` puts the session's memory store directories into the confinement lists (`allowed_roots` / `read_only_roots`) on its own. Those lists apply to file tools and leave `bash` unconstrained.

**"The session ran, so its memory store was mounted."** Under the `ant` CLI worker it was not. That worker does not mount memory stores, yet a session with one attached still proceeds. The agent sees nothing at `/mnt/memory/<store-name>/`, and nothing is synced back. To keep CLI polling and gain memory, leave `ant beta:worker poll --on-work` running on the host and call the SDK's `EnvironmentWorker.handle_item()` inside each per-session sandbox, where it services the work item that the poller claimed.